**A setup snippet for `ant`, explained block by block**

The commands below prepare a developer's terminal to use the `ant` CLI with Claude Models on Google Cloud (Anthropic managed), the Claude API that Anthropic runs and that is reached with Google credentials. The developer previously used Anthropic's Workload Identity Federation, so those variables are still around.

```bash
unset ANTHROPIC_API_KEY ANTHROPIC_AUTH_TOKEN ANTHROPIC_PROFILE
unset ANTHROPIC_FEDERATION_RULE_ID ANTHROPIC_ORGANIZATION_ID \
      ANTHROPIC_SERVICE_ACCOUNT_ID ANTHROPIC_IDENTITY_TOKEN \
      ANTHROPIC_IDENTITY_TOKEN_FILE
unset ANTHROPIC_WORKSPACE_ID

export ANTHROPIC_GOOGLE_CLOUD_PROJECT="my-project"
export ANTHROPIC_GOOGLE_CLOUD_WORKSPACE_ID="wrkspc_..."

gcloud auth application-default login
ant auth status
```

One precondition sits outside the snippet: a current `ant`, meaning the latest release and no lower than 1.43.0 (`ant apply` states its minimum separately). On anything older than 1.39.0 the two `export` lines have no effect, and requests may be delivered to the Claude API.

The first two `unset` commands remove settings that rank above the Google Cloud configuration. All five federation variables are named because each one, on its own, takes priority.

The third `unset` addresses a different problem. `ANTHROPIC_WORKSPACE_ID`, like the `--workspace-id` flag, makes `ant` attach a header that this platform turns away. The workspace belongs in `ANTHROPIC_GOOGLE_CLOUD_WORKSPACE_ID`.

Flags can replace the exports: `--google-cloud-project` and `--google-cloud-workspace-id` carry the same two values.

Signing in is Google's job here, which is why the snippet calls `gcloud` and has no `ant auth login` line; that command is irrelevant on this platform. The last command is the test. Setup is finished when `ant auth status` reports `Google Cloud` as the active credential.